Tomasz manages the systems at an architecture practice that runs on Google Workspace. He wants @Claude, the agent tagged in Slack, linked to it, and before he clicks anything he asks how the sign-in happens and where the access ends up being kept.

According to the `config-guide` skill of the claude-tag-troubleshoot plugin, Google Workspace is an example of an OAuth-based connection, a connection being an authenticated link to an external service. This kind walks the admin through the provider's consent flow. The token that results is stored as a credential on the identity profile the admin chose, so Tomasz needs to pick the right profile first.

He opens claude.ai → admin settings → Claude in Slack, selects the identity profile that should carry the integration, adds it under Connections (or Presets), and completes the consent flow when prompted.